**Image source types: `base64`, `url`, and `file`**

`base64`, `url`, and `file` are the three image source types that the Claude Messages API accepts. Each one is a value for the `type` field within the `source` object of an image content block. With `base64`, the encoded image data goes into the request itself. With `url`, the request gives a web address for the image. With `file`, the request points to an image that was uploaded through the Files API.